An analyst at a pension fund has to explain to a committee why two currencies have moved differently. The committee tends to ask where each claim comes from, so a confident summary with nothing behind it will not do.

Within the FXMacroData plugin for Claude, the skill that fits is macro-evidence. Its stated job is to research macro releases, currency drivers, policy curves and positioning, using FXMacroData tools and explicit source evidence. The listing names three uses for it: macro briefs, release context and comparative currency research. The analyst's assignment is the third kind, a comparison between currencies, and the explicit evidence is what the committee is asking for. If the committee later wants a short economic overview or background on a specific data release, those are the skill's other two intended uses.